An associate covering a company with four product lines needs to show how each line contributes to total sales over ten years. The initiating-coverage skill in Anthropic's anthropics/financial-services repository handles this in Task 4 (Chart Generation) with a mandatory stacked area chart drawn by matplotlib's `ax.stackplot`. Here `years` and `product_a` through `product_d` are lists taken from the Task 2 financial model.

```python
fig, ax = plt.subplots(figsize=(10, 6))
ax.stackplot(years, product_a, product_b, product_c, product_d,
             labels=['Product A', 'Product B', 'Product C', 'Product D'],
             colors=['#1f77b4', '#ff7f0e', '#2ca02c', '#d62728'],
             alpha=0.8)
```

Stacking the series shows each product's share and the total at once. The figure measures 10x6, the x-axis reads "Year" and the y-axis reads "Revenue ($M)". The title is "Figure 3 - Revenue by Product/Segment (2020-2029E)", and the file is saved as `chart_03_revenue_by_product_stacked_area.png`.